**Could someone post a complete C# sample where Claude answers a question using tools from a remote MCP server? I learn best from something whole.**

This one pairs the Anthropic C# SDK with the MCP C# SDK (the `ModelContextProtocol` library) and points at the server at `https://learn.microsoft.com/api/mcp`:

```csharp
using Anthropic;
using Microsoft.Extensions.AI;
using ModelContextProtocol.Client;

AnthropicClient client = new();

IChatClient chatClient = client.AsIChatClient("claude-opus-5-6")
    .AsBuilder()
    .UseFunctionInvocation()
    .Build();

McpClient learningServer = await McpClient.CreateAsync(
    new HttpClientTransport(new() { Endpoint = new("https://learn.microsoft.com/api/mcp") }));

ChatOptions options = new() { Tools = [.. await learningServer.ListToolsAsync()] };

Console.WriteLine(await chatClient.GetResponseAsync("Tell me about IChatClient", options));
```

Read it in four steps. The `AnthropicClient` is exposed as an `IChatClient`, the interface from `Microsoft.Extensions.AI.Abstractions`, with function invocation added. `McpClient.CreateAsync` connects to the server. The result of `ListToolsAsync()` goes directly into `ChatOptions.Tools`. Finally, `GetResponseAsync` sends the prompt along with those options.